Fast mode is a research preview that generates output tokens significantly faster, at premium pricing. Support for Claude Opus 4.7 was added on May 12, 2026. A request enables it by setting `speed: "fast"` together with `model: "claude-opus-4-7"` and including the `fast-mode-2026-02-01` beta header. At that release, pricing, rate limits, and waitlist access were the same as for fast mode on Claude Opus 4.6.